**Timeline: One Zoom Recording, from Meeting to Storage**

This timeline traces a single cloud recording through the four-step recording pipeline example in the Zoom plugin's rest-api skill. The plugin is part of Anthropic's knowledge-work-plugins repository on GitHub.

**Before the meeting.** The app has already completed step one by subscribing to recording-related webhooks, which are event notifications that Zoom sends to the app.

**The meeting ends.** The recording may not be ready yet. The example cautions that, because of processing delays, an app should not assume the recording is available the moment the meeting finishes.

**A webhook arrives.** Step two begins. The app fetches the recording files by way of the recordings endpoints.

**The download runs.** Step three retrieves the files with authenticated requests. Each file is downloaded from its `download_url`, and the app must be prepared for that address to answer with a redirect. The example counts unhandled redirect responses from `download_url` among its common pitfalls.

**The files are stored.** Step four places the recordings in the developer's own system. S3 and GCS are the storage options that the example mentions, with room left for others. The same step calls for tracking status.

In order, the four steps are to subscribe to webhooks, fetch the recording files, download them with authentication, and store them while tracking status.